The Binder Gauntlet guide in Anthropic's anthropics/life-sciences repository expects its binder design use case to fall under the program's Standard Use grant. It cites the program's launch post, which names basic science and R&D among the areas Standard Use is designed for. The guide cautions that it does not decide scope: whether an organisation's work is in scope depends on the use case that organisation declared and had approved. Anyone unsure which category to file under is told to ask their program contact.